**Just checking: the built-in browser in Claude Desktop 3P stays off until an admin enables it, correct?**

Correct. In Claude Desktop on third-party (3P), the version that routes model inference through a provider your organization configures, the built-in browser is off by default. An admin enables it by setting `builtinBrowserEnabled` to `true` in the managed configuration and restarting Claude Desktop, or by using the Enterprise Admin Console if the app is managed there. Once the feature is on, it adds a Browser pane, and that pane is where people sign in to sites. Anthropic described this default in the Claude changelog on Sep 17, 2026.